**Q: I want one chart with Anthropic's Terminal-Bench scores from Claude Managed Agents next to the Claude Opus 5.5 system card numbers. Any problem with that?**

Yes, the two sets aren't comparable. The Claude Managed Agents runs used Terminal-Bench version 3.0 at `high` effort. The Claude Opus 5.5 system card reports Terminal-Bench 4.0, run in Claude Code at `max` effort. The Managed Agents scores can't be compared with the public Terminal-Bench leaderboard either.

Take care with small differences even within the 3.0 results. Each score is a raw pass rate over 148 attempts per model (74 tasks, two runs), and a single run swings by 5 to 11 points.